`organization_shared` is the `connection_type` of a billing connection's pushed authorization request (PAR) in Claude Platform OAuth (beta): an administrator approves the connection for a whole organization. `connection_auth_target` is `platform`, so the connection's requests route to the OAuth app's owner. `user_profile_id` names a user profile in your own organization that represents the customer, and that profile can't be archived.

```json
{
  "connection_type": "organization_shared",
  "connection_auth_target": "platform",
  "user_profile_id": "USER_PROFILE_ID"
}
```